UpdateAgent, served at `POST /v1/agents/{agent_id}` in the Claude Managed Agents beta, changes an agent's saved configuration in one of two modes. With a `version` value of 1 or higher in the request, it uses optimistic concurrency: the supplied version is checked, and a mismatch returns a 409. Without `version`, the update is unconditional and the last write wins. The field is optional, so either form is valid. Python and TypeScript expose the call as `client.beta.agents.update`, and Go as `client.Beta.Agents.Update`.